# Code review: `publish-mcp.yml` for a public repository

The change under review publishes an MCP server to an organization namespace on the MCP Registry (in preview) with a GitHub Personal Access Token. It triggers on `pull_request_target`, checks out the pull request's head code, runs on a self-hosted runner, and keeps `MCP_GITHUB_TOKEN` as a repository secret.

**Blocking: the trigger.** `pull_request_target` executes in the base-repo context with our secrets available, so an untrusted fork PR whose code we check out could exfiltrate the token. An environment branch rule would not stop that, because the ref is still the base branch; only required reviewers do. Please publish on version tags.

**Blocking: the runner.** On a public repository, fork PRs may be able to schedule jobs onto self-hosted runners. The publish job should stay off them.

**Blocking: secret storage.** Move the organization token to an Environment secret on `mcp-registry-publish`. Adding the `environment:` line is not enough. If the environment doesn't exist, GitHub auto-creates it without protection rules at the first run, and the job would go on reading the repository secret. The token must be stored on the environment, and the environment's rules must be configured.

Suggested header:

```yaml
on:
  push:
    tags: ["v*"]

jobs:
  publish:
    runs-on: ubuntu-latest
    environment: mcp-registry-publish
    permissions:
      contents: read
```

**Optional.** With a tag trigger, the version in `server.json` can be taken from the tag. This step sits after login and before `./mcp-publisher publish`:

```yaml
      - name: Set version in server.json
        run: |
          VERSION=${GITHUB_REF#refs/tags/v}
          jq --arg v "$VERSION" '.version = $v' server.json > server.tmp && mv server.tmp server.json
```